**I want to take my published Claude chat artifact offline for a week and republish it later. "Unpublish" is just a toggle, isn't it?**

It isn't reversible. Clicking "Unpublish" revokes access to a published chat artifact (a legacy artifact published on a Free, Pro, Max, or Ultra plan), and you can't publish that artifact again afterward. To share it later, you'll need to create a new artifact.

Unpublishing also permanently deletes any personal and shared storage data the artifact used. If people have been saving items in it, such as entries in a shared tracker, that data is gone once you unpublish, so the button doesn't suit a one-week pause.